A freelance web developer already relies on Anthropic's coding agent every day and is thinking about switching terminals. He wonders whether many people actually run that agent inside the terminal he is considering, or whether he would be an early tester.

For Warp, Anthropic's case study gives the count. At the time it was written, Warp's terminal had run 10 million Claude Code sessions to date, with over 400,000 sessions each week. The first number is a cumulative total and the second is a weekly rate. The case study also says Warp provides a modern environment for running Claude Code locally, which is the setup the freelancer has in mind: his usual agent, started from Warp's terminal on his own machine.